To reach the next page of Workspaces from `GET /v1/organizations/workspaces` in the Claude API, take the ID at the end of the current `data` array and pass it as `after_id`; List Workspaces supplies that value as `last_id`. For the previous page, the ID at the start of the array goes into `before_id`, and it is supplied as `first_id`. Either field may be null. Requests filtered by `user_profile_ids[]` cannot use `before_id`.